Priya has taken over her team's self-hosted Claude Code environment, where their own machines, called runners, run the sessions. Her predecessor left a handover note with one open item: list which controls decide how much data travels to Anthropic from the Linux VM that session traffic passes through.

That VM runs the self-hosted Agent Proxy, which is in public beta. Sessions reach their allowed hosts through it, and it connects to the Anthropic API. Hosting it on her own VM doesn't keep everything local, because the proxy sends some data to Anthropic, including request checks, API calls, and GitHub traffic.

The Agent Proxy has three ways to limit what Anthropic receives from it:

* redaction
* request hooks
* secret references

Priya writes those three into the note as the controls to review, and adds that the proxy's public beta limits should be checked before anyone sets up another one.